# Decision Guide: Does the Claude Console Playground Fit the Job?

Playground is the current name of the Claude Console tool formerly known as Workbench. Anthropic announced the new name in a claude.com changelog entry for API accounts, "Workbench is now Playground." The cases below match common needs against what Anthropic said about the tool in that entry.

**You want to try a model or an API feature and have written no code yet.**
Playground fits. It is meant to let you experiment first and program afterward.

**You need to test a particular Messages API parameter.**
Playground fits, whichever request setting you have in mind, because its support extends to every Messages API parameter.

**You want an experiment to turn into working application code.**
Playground fits, by Anthropic's account. Each run shows the API response together with the full SDK request (the call as made through a software development kit). Anthropic gives this as the reason that whatever works in Playground carries straight into your code.

**You need a saved record of the prompts you have tried.**
Playground did not provide one when the rename was announced. It did not save prompt history, so a prompt worth keeping had to be kept somewhere else.

**You need your prompts evaluated.**
This was also missing at the time of the changelog entry: Playground did not evaluate prompts.

Both limits were stated with the word "currently," so they describe Playground as it stood at the announcement of the rename from Workbench.